A member of a Claude organization who wants Claude to query Databricks data, search indexed documents or run Unity Catalog functions has a personal step to complete, even when the organization owner has finished the setup. The owner's work adds the connectors for the organization. What remains for the user is to go to their own connectors and connect each Databricks connector there.